**Auto mode classifier in Claude Code: infrastructure-as-code destruction**

The classifier that reviews actions in Claude Code's auto mode blocks these four commands by default:

```bash
terraform destroy
pulumi destroy
cdk destroy
terragrunt destroy
```

It likewise blocks applying a plan that destroys resources, applying infrastructure changes to a protected infrastructure-as-code (IaC) scope, and draining and removing cluster nodes. Protected IaC scopes are among the environment entries that you can narrow to concrete names.